**Starting over without wiping the sandboxes' network policies**

The sandboxes' network policies are at stake when a reinstall of the self-hosted Claude Managed Agents sandbox chart fails on GKE. The safe response has two parts: fix the cause of the failure, and repeat the reinstall step. No separate cleanup belongs between attempts, and the step itself already deletes Helm's history. The tempting command that would delete those policies, and that you shouldn't run here, is `helm uninstall`.